Suppose an AI application connects to three programs that provide context, such as a filesystem server, a database server and the Sentry server. It creates three separate connection components, one per server, and each holds a dedicated connection to its own server. The application is the MCP host, the components are MCP clients and the programs are MCP servers. This one-client-per-server arrangement is the client-server architecture of the Model Context Protocol (MCP).